**My console app just sits there after I start Zoom SDK auth on Windows. How do I wait with a time limit and still see something happening?**

Use the pattern from the Zoom plugin's Windows Meeting SDK guide, `WaitForAuthenticationWithProgress(int timeoutSeconds = 30)`. It loops while the global flags `g_authenticated` and `g_exit` are both false. Each pass drains the Windows message queue, then sleeps 100 ms:

```cpp
MSG msg;
while (PeekMessage(&msg, NULL, 0, 0, PM_REMOVE)) {
    TranslateMessage(&msg);
    DispatchMessage(&msg);
}
```

Every 5 seconds it prints "Still waiting..." with the elapsed seconds. Once the timeout is reached, 30 seconds unless you pass another value, it returns false. The guide names a missing Windows message loop as the most common reason the authentication callback never arrives.